The first version of a wedding-planning agent had its Notion key pasted into the system prompt. That is unsafe on Claude Managed Agents, because prompts persist in the session's event history. The key belongs in a vault as an environment-variable credential, created with `client.beta.vaults.credentials.create(...)` in this shape:

```json
{
  "display_name": "Notion API key for sandbox",
  "auth": {
    "type": "environment_variable",
    "secret_name": "NOTION_API_KEY",
    "secret_value": "ntn_your-secret-here",
    "networking": {
      "type": "limited",
      "allowed_hosts": ["api.notion.com"]
    },
    "injection_location": { "header": true, "body": false }
  }
}
```

The label, `display_name`, sits at the top level, and everything else goes inside `auth`. `secret_name` is the credential's key, and `secret_value` holds the real secret. `networking` names the hosts for which the secret can be substituted. The optional `injection_location` picks the request parts. The sandbox sees only a placeholder, replaced at egress. Attach the vault through `vault_ids` at session creation. Self-hosted sandboxes don't support this credential type.